Automatic caching is the recommended way to use prompt caching in the Claude API. It is turned on by a top-level `cache_control: { type: "ephemeral" }` parameter on the request, which automatically caches the last cacheable block. In the TypeScript SDK, the parameter sits beside `model` and `max_tokens` in the call to `client.messages.create`.

```typescript
const response = await client.messages.create({
  model: "claude-opus-5-6",
  max_tokens: 16000,
  cache_control: { type: "ephemeral" }, // auto-caches the last cacheable block
  system: "You are an expert on this large document...",
  messages: [{ role: "user", content: "Summarize the key points" }],
});
```